A developmental biologist has spent years perfecting her assays on developing wings. Her next proposal is about one more protein, chosen mostly because her methods can handle it, and a colleague asks why anyone outside the lab should care.

Anthropic's Bio-Research plugin calls this trap "The Truffle Hound." Its scientific-problem-selection skill warns against becoming so good at one system or technique that one fails to ask questions of biological import. It illustrates the trap with a pair of questions. The weak one is "What is the role of p190 RhoGAP in wing development?" The better one is "How do signaling pathways and cytoskeleton coordinate to control wing development?" To test her own proposal, she can use the skill's self-check: is the question driven by biological curiosity, or by what she is technically capable of doing?